Kong, Envoy, and Azure API Management support Claude Desktop gateway single sign-on through a JWT validation policy equivalent to LiteLLM's, with the same JWKS URL, audience, and issuer. For Microsoft Entra ID, the JWKS URL is `https://login.microsoftonline.com/YOUR_TENANT_ID/discovery/v2.0/keys`, the audience is the application's client ID, and the issuer is `https://login.microsoftonline.com/YOUR_TENANT_ID/v2.0`. The gateway then accepts a bearer token only if the tenant issued it for this application. Creating user records is a LiteLLM-only step that these gateways skip.